Adding up the bytes in a listing of a Claude Managed Agents memory store (public beta) has to skip the directory-like entries, because those carry only a path. Real memories, the text files in the store, also report a size and a SHA-256 hash as `content_size_bytes` and `content_sha256`. Python code tells the two apart by testing `m.type`, which is `"memory"` for a file and `"memory_prefix"` for a directory-like node, on each result of `client.beta.memory_stores.memories.list`.

```python
total = 0
for m in client.beta.memory_stores.memories.list(store.id, path_prefix="/"):
    if m.type == "memory":
        total += m.content_size_bytes
    else:  # "memory_prefix"
        print("directory:", m.path)
print(total)
```